**Clear privacy disclosure and customer consent in Zoom Cobrowse**

Clear privacy disclosure and customer consent are two of the best practices that the Zoom plugin's customer support co-browsing guide sets out for Zoom Cobrowse sessions, where an agent views a customer's browser. Under disclosure, the guide recommends informing the customer of what the agent can see and displaying an "Agent is viewing your screen" banner. Under consent, it recommends getting explicit consent before the session starts and allowing the customer to end it at any time.